**What replaces `enumNames` in MCP**

To label each option of a one-choice enum without the non-standard `enumNames` property, a Model Context Protocol (MCP) schema keeps value and label together in one object:

```json
{
  "type": "string",
  "oneOf": [
    { "const": "s", "title": "Small" },
    { "const": "m", "title": "Medium" }
  ]
}
```

The value lives in `const` and its display name in `title`. A top-level `title` and `description` are optional additions. This standards-compliant shape is `TitledSingleSelectEnumSchema`, introduced by SEP-1330 (created 2025-08-11). Any protocol change after that proposal's finalization is found in the current MCP specification and its changelog.